**Worked example: trading a Premium seat on a Claude Team plan**

An organization on the Claude Team plan has five Premium seats in its total seat allocation, along with its Standard seats. All five Premium seats are assigned. Premium offers higher usage limits, so those seats are meant for power users who need more capacity, while everyone else works on Standard. Needs have shifted: Dana, on Premium, no longer needs the extra capacity, and Marco, on Standard, does. Members can be reassigned within the allocation, so the Admin wants to trade their seats without buying a sixth Premium seat.

The obvious first move leads to a purchase. Upgrading a member normally means opening Organization settings > Members and selecting "Premium" in that person's Tier dropdown, a reassignment whose price difference is prorated by billing cycle and charged immediately. Here the Premium allocation is full, so selecting "Premium" for Marco would bring up a prompt to purchase an additional Premium seat.

The Admin uses the "No seat assigned" option instead, which takes a user off a seat temporarily without removing them from the organization:

1. Change Dana's tier to "No seat assigned." One Premium seat is now free.
2. Change Marco's tier to "Premium." He takes the open seat.
3. Change Dana's tier to "Standard."

Between steps 1 and 3, Dana is still a member of the organization but cannot use Claude, and she does not count toward the seat limit. If step 3 is forgotten, she remains without access until someone assigns her a seat.